A medical monitor is a role that Anthropic's clinical-trial-protocol skill lists in Section 10.5, Key Roles and Study Governance, marked "if applicable". The monitor provides safety oversight, reviews serious adverse events (SAEs) and assesses their causality, makes dosing decisions, answers protocol questions, assists with safety reports and holds emergency unblinding authority. Evaluating stopping rules is also the monitor's task if the study has no data and safety monitoring board (DSMB).